The Plugins API is an interface that lets Claude Enterprise admins manage their organization's plugins from their own tools and release pipelines. Anthropic announced its general availability in the Claude changelog under the heading "Plugins API is now generally available," filed for IT and admins. Access is limited: the API is available to eligible Claude Enterprise organizations.